A developer building a live sports-commentary assistant registers a model under a brand-new ID on a self-hosted Claude Managed Agents server. She needs to tell the server which request options that model will take.

That description goes in the model's entry in `models.settings`, the settings-file map of changes to the built-in model catalog. Two fields cover these options:

- `fast_supported` states whether the model accepts `speed: "fast"`.
- `inference_geo_supported` states whether the model accepts `inference_geo`.

For a model being added, `fast_supported` is required. The exception is an ID made of a known model's ID, then a hyphen, then more text. Because her ID doesn't follow that pattern, her entry has to include `fast_supported`.